A compliance-brief prompt for Claude Cowork can read: "Read this regulation against our product descriptions and current policies. Draft the compliance brief: what changed from the prior rule, which provisions apply to us and why, and for each what we need to do and by when. Save it to the folder for product and compliance leads." Comparing against company documents makes the brief name the products. Asking what changed puts new obligations at the top. Asking for actions and dates turns each applicable provision into a task with a deadline.